**Q: My manager reads only the top line of what our Claude Fable 5 agent sends back. How should I prompt it so that line counts?**

Ask Claude Fable 5 to lead with the outcome, so its first sentence answers "what happened" or "what did you find", with supporting detail and reasoning following. State that readability and conciseness are different things and that readability matters more. Then define how to be brief:

```text
The way to keep output short is to be selective about what you include (drop details that don't change what the reader would do next), not to compress the writing into fragments, abbreviations, arrow chains like A → B → fails, or jargon.
```

The instruction gets shortness by choosing what to include rather than by squeezing the prose.